While tidying up her company's Anthropic organization, an IT administrator named Sofia finds several access groups and cannot remember which ones a person made by hand and which arrived from the company's sign-in system.

The `anthropic_rbac_group` resource in the Anthropic Terraform provider (public beta) answers this through `source_type`, a read-only String that tells how the RBAC Group (role-based access control group) was created. It has two available values. The value `"direct"` marks a group created directly, for example in the organization's admin settings. The value `"scim"` marks a group provisioned by the identity provider.

For each group that Terraform tracks, Sofia reads `source_type` and sorts the groups by origin. Because the attribute is read-only, it reports the group's history and cannot be set in a configuration.